**Worked example: showing progress from a Claude Opus 5.6 coding agent**

A developer builds a coding assistant on the Claude API with Claude Opus 5.6. Users notice that tools start running before the assistant has said anything about its approach, which is a known tendency of Opus 5.6 in agentic coding. The developer adds this to the system prompt:

```text
Before you start, tell the user in a sentence or two what you plan to do. While you work, give the user a short update alongside your next tool call whenever you start a major new part of the work, change your plan, or launch something slow.
```

In Anthropic's testing, this text led Claude Opus 5.6 to share its plan first reliably, and output tokens rose by about 10 percent.

The plan now shows up in the interface, yet some updates are missing. The cause lies in the content block types. Claude Opus 5.6 delivers the plan and most short updates as `text` blocks. Any update longer than a sentence or two comes as a progress-update `thinking` block, and those blocks are empty by default.

To fill them, the developer enables the `thinking-display-updates-2026-08-18` beta and sends this setting:

```json
{
  "thinking": {"type": "adaptive", "display": "updates"}
}
```

Each progress-update block now carries a summary of its update, and the model's reasoning remains hidden. The last change is to the rendering logic: the interface displays the `text` blocks along with every `thinking` block that has text. With both kinds on screen, users see the opening plan, the short notes, and summaries of the longer updates.